**Troubleshooting questions about Canva in the canva-creator skill**

The answers below come from the Canva API reference in canva-creator, a skill in Anthropic's small-business plugin.

*Why does a design preview show only a broken "Show Image" placeholder?*
That placeholder appears when the thumbnail from an autofill response is embedded in markdown and has expired. The thumbnail, served at `design.canva.ai/...`, is a short-lived authenticated CDN URL that expires within minutes. For this reason the skill tells Claude to export each design after generation and before showing previews. The output of `POST /exports` is described as a permanent URL that can be embedded in chat previews, attached to HubSpot posts and shared with the owner.

*Which tool gives a permanent link through Cowork's Canva connector?*
The MCP tool `export-design` returns a permanent download URL. `get-design-thumbnail` returns a per-page thumbnail that is more stable than the autofill one, yet still not permanent. `get-design` supplies metadata only (title, owner, page count and thumbnail), and `upload-asset-from-url` returns an `asset_id` for one URL per call.

*Why is a Pro or Teams user asked to edit in Canva?*
Generation on those tiers is semi-manual. Claude creates the design shell and fills in what the API allows. The user makes the brand-specific edits in Canva and hands back the design ID for export.

*Why did generation pause for a minute?*
The first `RATE_LIMIT_EXCEEDED` error in a session is treated as a transient spike, so Claude waits 60 seconds and retries only the affected candidate.

*Why did generation stop entirely?*
A second rate-limit hit in the same session, or any `quota_exceeded` or daily-cap error, makes Claude stop without retrying and surface progress. The owner then chooses among dropping to 1 candidate per remaining row, pausing and resuming in 60 minutes, or stopping and moving to captions with what is already generated.